**`mcp_oauth` and `static_bearer`: the header they send**

`mcp_oauth` and `static_bearer` are the two MCP credential types that a Claude Managed Agents vault can hold. Both present the token to the MCP server in the same form:

```
Authorization: Bearer <token>
```

Neither type has a field for choosing another scheme, so the vault always sends `Bearer`. Anthropic's Sentry triage quickstart lists this among the gotchas of connecting an agent to Sentry's hosted MCP server.